The Claude for Manufacturing artifact style guide, `shared/artifact-style.md`, sorts the plugin's output into three kinds and makes only one of them an artifact. A report, dashboard or ranked analysis becomes an HTML artifact in the plugin's house style. A dataset becomes an XLSX workbook with a tab per entity, because it is meant to be filtered, pivoted and checked. A controlled document goes in the plant's own template.